**Q: Copy with numbers in it: what proof does the marketing-claims-review skill look for?**

In Anthropic's claude-for-legal repository, the product-legal plugin's marketing-claims-review skill calls these specific factual claims: measurable, specific statements that a reasonable person might rely on. It pairs examples with the substantiation to look for:

- "50% faster than [competitor]" needs benchmark data, a disclosed methodology and a date.
- "Saves 5 hours per week" needs a study or customer data, with the sample disclosed.
- "Trusted by 10,000 companies" needs an actual count of companies that currently trust the product. A tally of cumulative signups does not qualify.